**How do I read the Claude Code managed settings for one RBAC Group?**

Send a `GET` request to the group's own path. The beta Claude API calls this endpoint Get RBAC Group Claude Code Managed Settings, and it retrieves the Claude Code managed settings of a single RBAC Group:

```
GET /v1/organizations/claude_code/managed_settings/rbac_groups/{rbac_group_id}
```

Replace `{rbac_group_id}` with the ID of the group whose settings you want. The ID is what separates this call from the list endpoint: a `GET` on `/v1/organizations/claude_code/managed_settings/rbac_groups`, without an ID, lists the RBAC Groups that have Claude Code managed settings instead of retrieving one group's settings.